# Decision guide: do Claude project tags cover this need?

Project tags (beta, Claude Enterprise plans) label a Claude project with codes so that most of its spend can be viewed by code. A tag is a category such as `client_matter`, and its value is the code set on a given project. They aren't available to organizations with a HIPAA configuration, customer-managed encryption keys, zero data retention (including for Claude Code), minimal data retention, or data stored outside the US, or to those that route Claude Desktop through their own model provider.

| Need | Covered in the beta? |
|---|---|
| Report one project by both cost center and client matter | Yes. Create separate tags such as `cost_center` and `client_matter`; a project holds as many as 16. |
| Charge half of a project to each of two cost centers | No. A tag has one value per project, and splitting spend across tags isn't included. |
| Tag an individual chat or session | No. Tags belong to projects. |
| Cap spending for a code | No. Spend limits by tag aren't included. |
| Rename a tag or a value later | No. |
| Prevent project editors from changing a code | No. Tags can't be locked. Whoever can edit a project can change its tags and clear any that aren't required. On the new version of projects (beta), only the creator can tag. |

An eligible organization that decides against the feature can simply create no tags, because nothing changes until an Owner makes one. Switching project tags off altogether is a request to the organization's account team.